**The `capabilities` object in the Claude Models API**

`capabilities` maps capability names to support details for a model in the Claude Models API. Each entry has a `supported` boolean, and keys are always present for all known capabilities, although the object as a whole may be null. Simple entries include `batch` for the Batch API, `citations` for citation generation, `image_input` for image content blocks, `pdf_input` for PDF content blocks, and `structured_outputs` for structured output, JSON mode and strict tool schemas.

```json
"capabilities": {
  "batch": { "supported": true },
  "citations": { "supported": true }
}
```

The excerpt shows two of the keys.